**Q: I'm new to equity research and saw "football field" in the initiating-coverage skill's report template. What is it, and what does it have to show?**

The football field is a chart that puts the ranges from all the valuation methods in one view. The template, in Anthropic's anthropics/financial-services repository, marks its format as critical: it "must be a horizontal bar chart showing all valuation methods."

Each bar runs from a method's low end to its high end. The template shows three: DCF (discounted cash flow) analysis, trading comps on an NTM (next twelve months) basis, and precedent transactions. Every method gets its own distinct bar color, a vertical line marks the current stock price, and the overall valuation range appears beneath. In the template's illustration, that range is $42 to $60 against a current price of $50.